**Honestly, what would real analytics data tell me about our Claude API workload that I can't guess from the code?**

A profile measured with the Usage and Cost Analytics API settles four things outright:

1. The real cache hit rate, from `cache_read_input_tokens` set against uncached input.
2. How much traffic already runs on the batch tier.
3. How tokens balance between input and output.
4. Where spend concentrates, by model, API key and workspace.

Claude Enterprise organizations get a shorter list. They can't split reports by API key, workspace or service tier, so the batch share and the per-key and per-workspace breakdowns are unavailable, while the cache rate, the input/output balance and the per-model view remain. Structural facts, such as the size of the system prompt, still come from reading the code.